**Q: On Bedrock, I pinned a model version that our `availableModels` list blocks. Will Claude Code's plan mode find the newest allowed version for me?**

No. On Amazon Bedrock, Google Cloud's Agent Platform, Microsoft Foundry, and Mantle, if the version you pinned is the one `availableModels` blocks, plan mode keeps using the session's model.

The substitution you have in mind belongs to the Anthropic API and Claude Platform on AWS. There, when the allowlist blocks the planning version, `opusplan` (Opus for planning, Sonnet for execution) can move to the newest allowed Opus, and `haiku` (which plans with Sonnet) can move to the newest allowed Sonnet, each under its own conditions.